**Briefing in questions: the dreaming research preview for Claude Managed Agents**

*What was announced, and when?*
On May 6, 2026, the Claude changelog published an entry titled "Build self-improving agents with dreaming in Claude Managed Agents." It introduced dreaming, a feature that reviews an agent's past sessions and saved memory, so that developers can build agents that improve themselves. The entry is labeled Beta, lists Memory as the feature, and gives API as the account type.

*Could anyone turn it on at announcement?*
No. Anthropic released dreaming as a research preview, and developers have to request access. The feature is gated by a beta header whose value is `dreaming-2026-04-21`. The date in that header, 2026-04-21, differs from the May 6, 2026 announcement date.

*What can dreaming find that an ordinary session misses?*
According to Anthropic, it surfaces patterns that a single session can't see. Recurring mistakes are one example. Preferences shared across a team are another.

*Does dreaming change an agent's memory without oversight?*
That depends on the developer, who chooses how much control to keep. One option allows dreaming to update memory by itself. The other holds the changes for the developer to review before they are applied.

*What does a developer need to settle before using it?*
There are three items: a request for access to the research preview, use of the `dreaming-2026-04-21` beta header, and a decision between automatic updates and reviewed updates to the agent's memory.